Ana, a product-minded engineer, was working in a Claude Code cloud session and wanted to map out a refactor before any files changed. The planning command would not begin, and she saw:

```
/plan didn't start. Type it yourself in a session that only your account can send to
```

This message appears in Claude Code cloud sessions, and it states two requirements: Ana must type `/plan` herself, and she must do it in a session that only her own account can send to.

The fix is to open a fresh session. She goes to https://claude.ai/code, starts a new session there, and types `/plan` into it. Both parts belong to the remedy. The session is a new one started at that address, and the command is one that she enters personally once the session is open.